On a device configured by a Claude apps gateway, the model list comes from the gateway, and the gateway can't flag individual models in that list. As a result, users of Claude Desktop on third-party (3P) on such devices have no way to enable the faster, more expensive response option in Code. The same limit applies to any session started through a corporate launcher. In other setups, from version 20.10192.0, that option (fast mode) depends on an administrator setting `supportsFastMode` to `true` on a model's `inferenceModels` entry.